Claude Models on Google Cloud (Google managed) handles Claude Opus 5.6 differently under Enterprise Frontier Safeguards (EFS), Anthropic's beta Zero Data Retention (ZDR) offering built around a customer-owned bucket. On this platform, EFS might not write the model's data to your bucket, and eligible customers can qualify for ZDR on it without a bucket. Ask your Anthropic account team to confirm ZDR for Claude Opus 5.6 before you rely on it, even if you do have a bucket.